**Q: In Claude Managed Agents, where do network settings live? I can't tell whether to look at environments or at cloud containers.**

Look at both, because networking appears under each. An environment, one of the core pieces of Claude Managed Agents next to agents, sessions and vaults, has cloud and networking configuration. Environments also come with management endpoints and a reuse model, which matters if you are deciding how many environments to maintain. Cloud containers have a runtime and image configuration, along with settings for network and storage. A question about images or storage therefore points to cloud containers, a question about management endpoints or reuse points to environments, and a networking question can involve either.